**`ssh` wrapper scripts for Claude Desktop on macOS and Linux**

An `ssh` wrapper script is a script that Claude Desktop runs in the position of the `ssh` program, either because it comes first on the user's `PATH` or because the `sshClientPath` setting names it. With Claude Desktop 4.16336.0 or later on macOS and Linux, such a script must leave the standard error of `ssh` untouched. Otherwise, sign-ins to SSH remote sessions that need a prompt fail.